**Can I tighten the bucket policy by hand after applying the EFS Terraform?**

Leave it alone. Once the Enterprise Frontier Safeguards (EFS) file is applied, the bucket configuration, bucket policy, key policy, roles and role policies must not be edited. On a reapply, keep the same region and values. Only `review_expiry_days` may change, plus `transcripts_expiry_days` if Anthropic gives you another number.

Also never apply the file in a directory where an older file was applied. If your Terraform outputs show role names without the 20 characters derived from your IDs and bucket name, such as `anthropic-efs-ingest`, the apply would delete those roles and cut off Anthropic's access. Leave them as they are and contact Anthropic.